**Q: Two small confusions on the Desktop usage page: late-evening activity lands on the next day, and I can't find the Code tab anywhere.**

Both come from how the **Desktop usage** page for Claude Desktop third-party (Desktop 3P) deployments presents its data.

Days on the page are in UTC, so activity near midnight in your own time zone can fall on a different date. There is one exception: the times of Claude Code settings downloads, which record when Claude Code outside the desktop app fetched your organization's settings, are in your browser's time zone.

Usage from Claude Desktop's Code tab is there under another name. The page labels that tab **Claude Code**.